**`expiresInSeconds` for Claude file uploads in PHP: would six months work? And can it be fractional?**

No on both counts. For a Claude Files API upload through `$client->files->upload()` in the Anthropic PHP SDK, `expiresInSeconds` must be a whole number of seconds between these limits:

- Minimum: 3,600 seconds, which is 1 hour.
- Maximum: 7,776,000 seconds, which is 90 days.

Six months is well past the 90-day ceiling. The countdown begins at the moment of upload, so a file uploaded with `expiresInSeconds: 7776000` expires 90 days after that upload. The value can't be changed later, a message that references the file after expiry fails, and expiry is not a guaranteed-deletion control. Calling `$client->files` with no beta header needs SDK 0.43.0 or later.